An agent configuration bundles the five things that a Claude Managed Agents session runs: the model, the system prompt, the tools, the MCP servers and the skills. Two properties describe it. It is reusable, and it is versioned. For those who want to work visually, the Console agent builder is an interface in the Claude Console for creating agents, configuring them and testing them.